Back-office work in Claude Commerce Agents, handled by the merchant agent, defaults to `claude-opus-5-5`. The customer-facing shopping agent defaults to `claude-sonnet-5-5`. A third id, `claude-haiku-4-5-20251001`, is the default for the `memory_model` field. A deployment on the Anthropic API or behind a gateway can keep all three ids unchanged, since those targets use the same strings as the commerce-agents repository defaults.